Before a maintenance window, a platform engineer at a game studio writes a checklist. The studio's build and playtest agents run on self-hosted Claude Managed Agents, and the goal is to get their sessions reviewed automatically for problems by Monday.

The feature for this is risk detection, which checks agents' recent sessions and reports risks. Three items belong on the checklist:

1. **Release:** The server must run a self-hosted Claude Managed Agents release that includes risk detection. On a release without it, the engineer upgrades the server.
2. **Role:** The person who turns the feature on needs the `admin` role.
3. **Model access:** The server's inference credential must be able to call Claude Haiku 5.5, model ID `claude-haiku-5-5`, at the studio's inference provider.

With all three in place, the engineer opens **Risk detection** in the console on the server and clicks **Turn on risk detection**.